Ticketing, access control, attendee analytics, event operations and real-time business intelligence on an event platform can all be reached in everyday language through one connector in the Claude marketplace. That connector is ADITUS Evo, an MCP connector that joins AI assistants to the ADITUS Evo platform. According to its listing, these five areas are what it makes available through natural language.